# Case study: from demo to an in-house invoice entry agent

A logistics firm wanted Claude to key invoice data into a desktop program that has no API. It chose the Claude API's computer use tool, declared as `computer_toolset_20260801`.

**Week one: the demo.** The developers began with Anthropic's reference implementation (`github.com/anthropics/claude-quickstarts/tree/main/computer-use-demo`). It is meant as a starting point and ships with every component that Claude needs to use a computer, so they could try the task before building anything.

**Week two: their own environment.** The desktop program ran on the firm's own image, so the team built a custom setup, which calls for four pieces. A virtual machine met the need for a virtualized or containerized environment. A module implemented the tool's actions. An agent loop exchanged messages with the Claude API and ran the `tool_use` results through that module. A small web form gave users a way to start the loop, a role that either an API or a UI can fill.

**A constraint in the loop.** The first loop could execute a single action per round trip. Setting `disable_parallel_tool_use` to `true` within `tool_choice` limited each turn to at most one member `tool_use` block.

**More tools.** Invoices arrived as files, so the team listed the bash tool and the text editor tool in the same `tools` array as the computer use entry, along with a custom tool definition for looking up vendors.

**Caching.** A prompt caching breakpoint went on the toolset entry, as `cache_control` is entry only:

```json
{
  "type": "computer_toolset_20260801",
  "cache_control": { "type": "ephemeral" }
}
```

Once the loop was rewritten to run batches, meaning several actions in one turn, a second rule applied: a breakpoint on a `tool_use` or `tool_result` block inside a batch takes effect at the batch's end.